Marek spent Friday afternoon with Claude Code untangling a payment bug, quit the terminal, and on Monday launched `claude` again. The new run started with a blank conversation, so he began retyping a summary of Friday's findings.

He had started a new session. In Claude Code, a session is one run of `claude` in a directory, lasting from launch until exit, and every session carries its own conversation history. Project memory is different: the `CLAUDE.md` file persists across sessions, so Monday's run still had the project's conventions.

To get Friday's conversation back, Marek types `/resume` (or its alias `/continue`), which reopens a previous session so he can carry on where he stopped. When he finishes for the day, `/exit`, also available as `/quit`, closes the CLI.